Inside a shared container for a comic-book cataloging service, a developer asks for uncolored output and still gets color. On her own laptop, where `NO_COLOR` is set, asking for color works fine. She wants to know which setting wins.

The `ant` CLI for Claude Platform starts from a simple default: standard output is colored only when it goes to a terminal. The `--color` flag turns color on and `--no-color` turns it off:

```bash
ant models list --format json --no-color
```

Either flag overrides the `NO_COLOR` environment variable, which explains the laptop. Neither flag overrides `FORCE_COLOR`. If the container sets `FORCE_COLOR`, passing `--no-color` won't beat it, and she needs to remove that variable from the environment for the flag to take effect.